A museum's audio-guide team generates exhibit narration with Claude Opus 5.5. Most scripts are prepared overnight, but curators sometimes ask for a rewrite while standing in the gallery and want it quickly. Only those calls should be sped up.

In the Messages API, fast mode is chosen request by request. Setting `speed` to `"fast"` on a call opts that call in, at premium pricing, for up to 2.5x higher output tokens per second. With the Python SDK:

```python
client = anthropic.Anthropic()

response = client.messages.create(
    model="claude-opus-5-5",
    max_tokens=4096,
    speed="fast",
    messages=[
        {"role": "user", "content": "Rewrite the narration for the bronze-age room"}
    ],
)
```

The overnight scripts simply don't include `speed="fast"`. Before trying another model, the team should check that it offers fast mode on their platform, because some models also need the `fast-mode-2026-02-01` beta header on Messages API requests.